The Clinical Trial Protocol Draft Generation demo skill for Claude reviews two external resources, OpenFDA and ClinicalTrials.gov, looking for predicate devices and similar trials. The review is one step in how this sample skill moves from initial documentation about a new medical device or investigational drug to an initial phase 2 or phase 3 clinical trial protocol draft. Other steps include searching FDA guidances and running a sample size calculator.